**Q: I'm adding error handling around the Claude API call that enables a federation rule for a workspace. Is there an endpoint-specific error code I should look for, and where in the response would I find it?**

Yes. The beta Add Federation Rule Workspace endpoint (`POST /v1/organizations/federation_rules/{federation_rule_id}/workspaces`) can return the error code `sandbox_egress_restricted`, which comes with HTTP status 403. You read the code from `error.details.error_code` in the response body, so on a 403 your handler should inspect that nested field and compare it with `sandbox_egress_restricted`. That isn't the only possible failure. Like any method in the Claude API, this one can also return the general HTTP errors, and it rejects archived federation rules with HTTP 400, so keep a fallback branch for responses that don't carry this code.